**`iss`, `aud`, `exp` and `nonce` in the ID token**

`iss`, `aud`, `exp` and `nonce` are claims in a Sign in with Claude (beta) ID token, and a failure on any one means the token is rejected.

| Claim | Required value |
|---|---|
| `iss` | `https://identity.anthropic.com/users` |
| `aud` | the app's client ID |
| `exp` | a time in the future |
| `nonce` | the random value stored when the sign-in started |

Most JWT libraries handle the signature and `exp`. Many verify `iss` and `aud` only if the caller supplies the expected values, so supply them. The `nonce` comparison belongs in your own code.